Greg declined to have a household's portfolio saved to his analytics platform, and he now sees no risk figures in his prep.

The `/pre-meeting` skill in Anthropic's Claude for Financial Advisors plugin gives Claude a verbatim line for this case, said in place of the usual report of what it wrote to connected systems: *"[platform]'s risk and stress-test analytics aren't in this prep: they run only on a saved portfolio, and nothing was saved there without your OK."*

A second line covers a failed security search: *"[platform]'s risk and stress-test analytics aren't in this prep: its security search failed, so no position could be keyed and nothing was saved."*

Either line is the whole of it. Claude adds no invitation to reconsider and no offer of anything that reads a saved portfolio.